A security team may want to enforce policy on what agents do, which MCP (Model Context Protocol) servers and connectors they use, and how they call tools, while watching for prompt injection, exposed sensitive data, and malicious components in the ecosystem. Among the integrations built on the Claude Compliance API, Pluto Security covers this need in real time across three Anthropic surfaces: Claude Code, Cowork, and Office Agents. In a Claude Enterprise organization, only the Primary Owner can enable the Compliance API before a platform is connected.